# Comparing three scalar options of `anthropic_federation_issuer`

The `anthropic_federation_issuer` resource registers an external OIDC identity provider that an organization trusts for the jwt-bearer grant of RFC 7523. It is part of the Anthropic Terraform provider, which is in public beta at the address `anthropics/anthropic`. Three of its optional arguments take a single boolean or number.

| Argument | Type | Default | What it controls |
|---|---|---|---|
| `check_jti` | Boolean | true | Whether the exchange enforces JTI single-use (replay protection) for the issuer's tokens |
| `max_jwt_lifetime_seconds` | Number | 3600 (1 hour) | The largest allowed spread from `iat` to `exp`, from 1 to 176400 seconds (up to 49 hours) |
| `deletion_protection` | Boolean | `true` | Whether Terraform refuses to destroy or replace the issuer |

The first two govern assertions, the JWTs presented in the exchange, and they treat missing claims in opposite ways. A token with no `jti` identifier claim is accepted, without single-use enforcement, because `check_jti` reaches only assertions that carry one. The time claims are mandatory: an assertion needs both `iat` (issued-at) and `exp` (expiry), and one that lacks `iat` is rejected.

`deletion_protection` governs Terraform's own behavior. A destroy or a replacement archives the issuer, and either action requires first setting the argument to `false` and applying that change.

Dropping `check_jti` or `max_jwt_lifetime_seconds` from the configuration leaves the current value in place and does not restore the default. The nested `jwks` attribute, which sets how signing keys are obtained, follows the same rule.